An infrastructure engineer at a retailer runs an LLM gateway, a proxy that accepts Anthropic-format requests from Claude Code and forwards them to Amazon Bedrock. Support tickets from some developers quote `context_management: Extra inputs are not permitted`.

Those developers are likely on a version older than v2.1.304, which didn't retry this rejection. On v2.1.304 or later, when the upstream rejects the `context_management` field or its `anthropic-beta` value, Claude Code resends the request once without them, and later requests omit them. Claude Code recognizes the rejection by its message, for example one containing `context_management: Extra inputs are not permitted`, so the gateway should forward the error body unmodified. She can have developers update, or have them set `CLAUDE_CODE_DISABLE_EXPERIMENTAL_BETAS=1`. In her logs, a recovered request appears twice, the second time without the field and its beta value.